**Auditing a SPIRE, Okta or Kubernetes issuer before its next rotation**

Two questions apply to a self-operated issuer used with Claude Platform's Workload Identity Federation, whether it is a SPIRE OIDC discovery provider, a self-managed Kubernetes cluster or an Okta custom authorization server with a configured rotation schedule. Does a new key appear in the public key set (JWKS) 15 minutes or more before its first signature? Does the old key remain until every token signed with it has expired? Both belong in the issuer's key rotation policy. With managed identity providers this is typically already handled.